**Giving one person a custom role**

No direct link exists between a single member and a custom role in a Claude Enterprise organization. A person whose role is "Custom" receives access from the roles attached to the groups they belong to. The attachment can be made from either side: from the group, as it is created or edited under Organization settings > Groups, or from the role, using its groups selector under Organization settings > Roles and then "Save role."